`query()` called from inside a `UserPromptSubmit` hook in the Claude Agent SDK runs that hook again if its options register the same hook, and the recursion can go on forever. Omit the hook from the options of the inner call. In this TypeScript example, only the outer query registers `onPrompt`:

```typescript
const onPrompt: HookCallback = async (input, toolUseID, { signal }) => {
  // Inner call: options do not register onPrompt
  for await (const message of query({ prompt: "Analyze this codebase", options: {} })) {
    console.log(message);
  }
  return {};
};

for await (const message of query({
  prompt: "Review the project",
  options: { hooks: { UserPromptSubmit: [{ hooks: [onPrompt] }] } }
})) {
  console.log(message);
}
```